Session count alone can stand in the way of deleting a project in claude.ai's new projects experience. Once a project holds over 5,000 sessions, a Claude Enterprise organization's delete request may be turned down, with nothing removed. The refusal is possible rather than certain, and it arrives as 409 Conflict from Delete project in the Compliance API.